A systems analyst at a managed services provider is writing a tool that keeps clients' Zoom room templates in order, and he wants to map its add, view, edit and remove commands to real endpoints. The Room Template tag of the Zoom Conference Room Connector (CRC) API supplies five operations, shown in the Zoom plugin's reference in Anthropic's knowledge-work-plugins repository:

```
GET    /crc/room_templates                ListRoomTemplates
POST   /crc/room_templates                CreateaRoomTemplate
GET    /crc/room_templates/{templateId}   GetaRoomTemplate
PATCH  /crc/room_templates/{templateId}   UpdateaRoomTemplate
DELETE /crc/room_templates/{templateId}   Deletearoomtemplate
```

Listing and creating happen on `/crc/room_templates`, with GET and POST respectively. For one template, he puts its `templateId` in the path and sends GET to retrieve it, PATCH to update it or DELETE to remove it. The capitalization of the operation IDs varies, as `Deletearoomtemplate` shows.